**Worked example: reading the deployment log during Keycloak tests**

An administrator runs the realm `https://keycloak.example.com/realms/tickets`, which accepts workload authorization grants from a self-hosted Claude Managed Agents deployment for a single MCP server. A test agent has a Keycloak user with the role of every scope. No other agent is working. For every call below, the administrator uses a fresh session and a vault credential with every scope.

She begins with the **Audience** mappers and changes the MCP server's URL in all of the client scopes. The test agent calls a tool, and the session's deployment log has `did not accept`, which is the required result. Because this change covers the test with another audience, she marks that test as done too. She restores the URL, and the same call succeeds.

Next she opens the client profile, whose `jwt-claim-enforcer` executor requires the `platform` claim, and replaces the claim name with `platform_test`. Grants have no such claim. The log shows an `answer` of `invalid_request`, as it must.

After she restores `platform`, the repeat call ought to work, but its `answer` is `invalid_client`. On a call that must work, `invalid_client` or `invalid_grant` can come from the clocks. She finds that Keycloak and one of the deployment's servers differ by more than the allowed amount, which is less than 30 seconds, and has the clocks corrected. Since a test failed, she starts the full set again from the beginning, and deletes the test user when it's finished.